**Fields of the sample `BetaManagedAgentsBedrockAgent`**

`BetaManagedAgentsBedrockAgent` is the agent object returned by the beta Archive Agent endpoint for Claude Managed Agents on Amazon Bedrock. In Anthropic's example response it has `"type": "agent"` plus these top-level fields: `id`, `archived_at`, `created_at`, `created_by`, `description`, `mcp_servers`, `metadata`, `model`, `multiagent`, `name`, `resource_arn`, `skills`, `system`, `tools`, `updated_at`, `version` and `execution_identity`. The example shows `null` for `archived_at`, `multiagent` and `resource_arn`, and `1` for `version`.